**Asking Claude for an edit in words**

A webinar that should become short social clips, an interview that needs trimming to its best moments, and a podcast episode that needs cleaning up can all be handled the same way: the user describes the result to Claude. These three jobs are the sample requests given in the Claude marketplace for Descript, the video and podcast editor plugin that the user directs from Claude.